"Transport" is the term that MCP uses for the way an app, such as Claude Code, and an MCP server exchange messages. MCP has two main transports. One is stdio, short for standard input and output. The other is Streamable HTTP, in which the app connects to the server at a URL. Switching an MCP server to HTTP means changing its transport from the first of these to the second.